Live transcription and AI/ML work on Zoom need media streams of audio, video and transcripts, which is what RTMS (Realtime Media Streams) provides. Reacting to Zoom events needs notifications about meetings and users, which is the job of Zoom WebSockets. The two should not be mistaken for each other, according to `setup-zoom-websockets`, a skill in the partner-built Zoom plugin for Claude that compares them by purpose, data and use case.